**Q: I queried a workspace's rate limits on Claude Platform and some limits I know apply aren't listed. Also, every `source` says `workspace`. Am I missing something?**

You're seeing the default behavior. The Rate Limits API's workspace endpoint returns only overrides, the values stored on the workspace itself, so `source.type` is always `workspace` in that view.

Pass `include_inherited=true` to see inherited values too. Every limit value on the workspace endpoint carries `source`, which says where `value` comes from:

- `{"type": "workspace"}` marks an override stored on the workspace.
- `{"type": "organization"}` marks a value inherited from the organization.

With the parameter set, `source` lets you separate limits configured on the workspace from limits it takes from the organization.